**The Account tag of the Zoom CRC API**

Account is one of five tags, or endpoint groups, in the Zoom Conference Room Connector (CRC) API as listed by the Zoom plugin's `crc.md` reference. It contains two operations, both on the same path. GET reads the Cisco/Polycom room account setting, and PATCH updates it. Their operation IDs differ in capitalization, the first beginning with a lowercase letter.

```
GET   /crc/managed_rooms/account_setting   getCiscoPolycomRoomAccountSetting
PATCH /crc/managed_rooms/account_setting   UpdateCiscoPolycomRoomAccountSetting
```